An app that has to view and manage call logs across all subaccounts in Zoom works with five APIs: Get account's call logs, Get user's call logs, Get call log details, Delete a user's call history and Delete a user's call log. The Zoom plugin in anthropics/knowledge-work-plugins lists them together in its classic OAuth scopes reference, under the subaccount-level scope `phone_call_log:master`.